AWS requests from Claude Code's sandbox fail at AWS when the secret key is the only masked variable. The sandbox proxy has to re-sign SigV4 requests, and for that it needs the masked environment variables grouped as a single credential. The conventionally named AWS variables are linked automatically once their whole values are masked. For other names, the grouping is declared in a key limited to user or managed settings, `sandbox.credentials.awsPairs`.